**What should I type to get SOX controls documentation from Claude Cowork?**

*Got a prompt I can copy?*

Put your walkthrough notes, prior-year narrative, risk and control matrix template and system screenshots in one folder, give Claude access to it in the Claude desktop app, and paste this into Claude Cowork:

```
Here's how this process runs. Write the process narrative in our standard format, build the risk and control matrix mapping each risk to its control, owner, and frequency, and draw the flowchart. Flag any step where a control looks missing or a segregation of duties issue shows up.
```

The prompt requests three deliverables and also asks Claude to point out missing controls and segregation of duties issues. It works with or without the Finance plugin.